A terminal result ends an outcome in Claude Managed Agents (beta), but the session stays usable. An outcome is a task defined by `user.define_outcome` and graded against a rubric, and its terminal results are `satisfied`, `max_iterations_reached`, `failed` and `interrupted`. From that point the client has two options in the same session: carry on conversationally with `user.message`, or define a new outcome with another `user.define_outcome` event.